Getting Claude API access into a C# project takes a compatibility check and an install step. For compatibility, the minimum is .NET Standard 2.0, and later versions also qualify. For installation, the Anthropic C# SDK is distributed through NuGet, so a developer runs `dotnet add package Anthropic` to pull in the package named `Anthropic`.